Re-running `ant auth print-credentials` is how a long-running script keeps a valid OAuth token for the Claude API. The command, part of Anthropic's `ant` CLI, refreshes the token if needed. A copy passed through an environment variable does not get that treatment: it is short-lived and nothing updates it. The script should therefore repeat the load before expiry:

```sh
set -a; eval "$(ant auth print-credentials --env)"; set +a
```